`search_cases_by_concept` and `search_case_text` are two tools in the Descrybe Connector, part of the Descrybe Legal Engine plugin in the Claude marketplace. The plugin's listing states that the connector can search cases in two ways: by legal concept or by exact wording. Both kinds of search belong to the set of legal research tools that the connector gives Claude for working with U.S. primary law.